**Troubleshooting: computer use in the Claude Code CLI**

These entries apply to the built-in `computer-use` MCP server, through which Claude controls apps on macOS 14 or later in an interactive session. It is available on Pro, Max and Ultra plans, and in public beta on Team and Enterprise (Claude Code v2.1.336 or later, turned on by an Owner).

*Symptom: "Computer use is in use by another Claude session."*
Cause: only one session at a time can use the computer. A session takes a lock at its first computer use action and keeps it until the session exits. Finishing the task doesn't free the lock, so a session sitting idle after a completed job still blocks others.
Fix: the error names the session that holds the lock. Exit that session, then try again. When the holder has crashed, there is nothing to exit: the lock is released automatically once Claude detects that the process is no longer running.

*Symptom: the macOS permissions prompt returns again and again.*
Cause: macOS may require Claude Code to be restarted after Screen Recording, the permission that lets Claude see the screen, is granted.
Fix: quit Claude Code completely and begin a new session. Should the prompt still appear, open **System Settings > Privacy & Security > Screen Recording** and check that your terminal app is both listed and enabled.

*Symptom: Claude can't read small labels or controls.*
Cause: Claude Code downscales large screenshots automatically before it sends them to the model, and small text may be too small to read afterward.
Fix: make the text or controls larger in the app that Claude is looking at.